**Three moments for reducing tool output**

Tool output can be reduced at three points, and preserved thinking on the Claude API, which checks that history before a replayed `thinking` block is unchanged, treats them differently. Before the first send, the app may bound it freely. At a declared boundary, the app may prune, provided the prune is a pure function of the growing history. For other clearing after the send, hand the job to server-side context editing: `clear_tool_uses_20250919`, beta `context-management-2025-06-27`.